Managing delegate access to a Zoom Mail mailbox involves four API endpoints, and the Zoom plugin's granular scopes reference (in Anthropic's knowledge-work-plugins repository) assigns each its own OAuth scope. Listing the mailbox's delegates maps to `email:read:list_setting_delegates`. Fetching a single delegate maps to `email:read:setting_delegate`. Granting access uses `email:write:setting_delegate`, and revoking it uses `email:delete:setting_delegate`. Only the list scope has a plural resource name with a `list_` prefix. Appending `:admin` to any of them gives its second listed form, such as `email:delete:setting_delegate:admin`.